**Our Claude Console organization is paid up. Does that mean Claude Code fast mode works on every supported model?**

Being a paid organization is required, but there are further conditions that vary by model. For Opus 5, where fast mode is in research preview, a Console organization must have fast mode access provisioned. Until it does, fast mode requests on Opus 5 hit the fast mode rate limit and fall back to standard speed.

With Fable 5.2 or Opus 5.5, the extra factor is your organization's usage tier, which fast mode on those two models also depends on. Check the condition for the model you intend to run.